**Q: My understanding is that Claude for Manufacturing shows our rates on internal cost sheets but keeps them out of anything a customer sees. Have I got that right, and will it repeat them in chat?**

You have it right. The config profile's audience rule lets commercial rates be used and displayed in internal artifacts, meaning cost-basis sheets, internal margin lines and priced downtime. They never appear in a customer-facing artifact, the readable setup summary, the config profile page, the gaps list, sample data or logs.

Repetition falls under the echo rule. A rate is shown back once, in the approval draft at onboarding step 10, so the plant can catch a typo. After that it is used and shown where the audience rule allows, and it is confirmed by name, not value.